The study emphasis recommendation in the `exam-forecast` skill (law-student plugin, Anthropic's claude-for-legal repository) draws on both past exam patterns and current syllabus coverage, and divides study time into three tiers:

```markdown
**Heavy:** [topics likely to anchor the exam — 40-50% of study time]
**Moderate:** [supporting topics — 30-40%]
**Sanity check:** [topics covered but historically under-represented — 10-20%, just in case]
```